**Reading a C# call to Claude, I see no output format set in `MessageCreateParams`. How does it know what JSON shape to request?**

The shape comes from the type argument. In the Claude C# SDK, the generic `client.Messages.Create<T>()` overload uses `T` as the schema for structured outputs, which make Claude's response follow that schema. The SDK derives a JSON schema from `T` and transforms it, so the params only need `Model`, `MaxTokens` and `Messages`:

```csharp
var response = await client.Messages.Create<ContactInfo>(new MessageCreateParams
{
    Model = Model.ClaudeOpus5_6,
    MaxTokens = 1024,
    Messages = [new UserMessageParam { Content = "Extract the key information from this email: ..." }],
});

public record ContactInfo
{
    public string Name { get; set; } = "";
    public bool DemoRequested { get; set; }
}
```

Any plain C# class or record can serve as `T`.